**Finding when a skill was created or last changed, using Terraform**

Creation and last-update times for skills are available as ISO 8601 timestamps, stored as strings, in the public-beta Anthropic Terraform provider. They appear as `created_at` and `updated_at` on every entry in the `items` list of the `anthropic_skills` data source. Alongside them sit four more attributes, `display_name`, `id`, `latest_version_id` and `source`, which brings the total to six per skill. None of these can be written from a configuration, since all are read-only.

```hcl
data "anthropic_skills" "all" {}

output "last_updated" {
  value = data.anthropic_skills.all.items[*].updated_at
}
```